Funding is tight for a professor who leads a parasitology group at a public university, and she wants affordable access to Anthropic's research tools for her students. Her brother, who runs studies at a contract research firm, asks whether the same deal applies to him.

Anthropic offers a discounted Claude Team plan for scientists, and it includes access to Claude Science. It is available to active scientists at academic and nonprofit research institutions around the world. Eligibility is verified through the group's principal investigator, the scientist who leads the group, which here is the professor herself. Her brother's case is different: Anthropic directs for-profit companies, contract research organizations and industry R&D teams to its Team and Enterprise plans instead.